Some contracts define "business day" themselves or spell out receipt mechanics such as certified mail or email with read receipt. Where one does, its wording takes priority over a default weekend-and-holiday roll-back, and a difference between the two must be flagged. That is the order of precedence set by renewal-tracker, a skill in Anthropic's claude-for-legal commercial-legal plugin, which has Claude search for signals like "deemed received," "received by," a 5:00 p.m. local-time cutoff or a notice-method clause.